Capping how many telemetry destinations Terraform fetches from Anthropic takes a single Number argument. Leaving that argument out, or setting it to 0, fetches all items. The argument is `max_items`, and together with `workspace_ids` (List of String) it makes up the two optional arguments of the Anthropic Terraform provider's `anthropic_telemetry_destinations` data source.

```hcl
data "anthropic_telemetry_destinations" "everything" {
  max_items = 0 # all items are fetched
}
```